**Q: Our chat app stores Claude file IDs in its database and reuses them days later. Some were uploaded with a 24-hour lifetime. Will Claude just skip a stale attachment and answer anyway?**

No. A Messages API request that references an expired Files API file fails; it does not go ahead without the document. A file uploaded with `expires_in_seconds: 86400` expires one day after upload, and that setting can't be changed afterwards. Save the file's `expires_at` value next to its ID and compare it with the current time before sending a request. If the time has passed, upload the file again and use the new ID. For documents that users return to indefinitely, omit `expires_in_seconds`, and the file persists until you delete it.